Wen operates a self-hosted runner for her team's Claude Code sessions. Their build script calls `claude -p` from inside a session to summarize test failures, and each of those inner runs gets a session ID and transcript of its own. She has been matching them back to the outer session by timestamp.

Claude Code has an environment variable for this, `CLAUDE_CODE_DISABLE_NESTED_SESSION_ID`. When it is set to `1` in the self-hosted runner's environment, a `claude -p` run started inside a session uses that session's ID and transcript instead of its own. Wen adds this line to the environment that her runner starts with:

```bash
export CLAUDE_CODE_DISABLE_NESTED_SESSION_ID=1
```

The variable requires Claude Code v2.1.317 or later.